Google Merchant Center - Automations.app is a plugin listed in the Claude marketplace on claude.com. Its listing describes three kinds of work. The plugin audits product feeds. It diagnoses disapprovals and missing free-listing visibility. It also prioritizes fixes in three areas: catalog, shipping and promotions. The listing names two kinds of input for this work, Merchant Center exports and authorized read-only reports.